**Limits and caps for unattended Claude Code runs**

Permission rules, the `dontAsk` permission mode, a container or VM, a worktree (a separate checkout), and the one branch the run may push to are all ways to restrict what an unattended Claude Code run can touch. A cap is what stops the run. With `-p`, the flag that runs Claude Code once and exits, you set one using `--max-turns` or `--max-budget-usd`. A spend limit is another option for capping it.